# From Policy Conflict to Signature: A Sequence in /vendor-ai-review

The `/vendor-ai-review` skill in the ai-governance-legal plugin (anthropics/claude-for-legal) reviews vendor AI terms against a team's governance positions. This sequence traces a review run by a user whose configured Role is Non-lawyer.

**Stage 1: A conflict surfaces.** The company's AI policy requires human review for certain use cases, but the vendor's terms say AI outputs are final. The skill lists this as a common conflict and assigns the fix to the company: its own workflow must impose the human step, rather than the vendor terms.

**Stage 2: The report is drafted.** Under the title "Vendor AI Review: [Vendor Name]", it records the document reviewed, the date, the use case(s) and a governance tier of Standard, Elevated or High. A two-sentence Bottom line says whether deployment can proceed and what must change first, followed by issue counts at 🔴, 🟠, 🟡 and 🟢 severity. The remaining sections are Term-by-term, AI addendum status, AI policy consistency, Recommended redlines and "If they won't move". A review or redline draft for attorney consideration does not trigger the signature gate.

**Stage 3: The execution version arrives.** Before recommending signature, Claude is instructed to read `## Who's using this` in the plugin's CLAUDE.md. Because the Role is Non-lawyer, it asks whether an attorney has reviewed the agreement, and it may not continue without an explicit yes.

**Stage 4: The user has no lawyer yet.** The skill points to the professional regulator's referral service as the quickest start. In the US that is the state bar, and in England & Wales the SRA or Bar Standards Board. In Scotland, Northern Ireland, Ireland, Canada or Australia it is the Law Society, and elsewhere the jurisdiction's equivalent.